A traffic growth schedule tuned for one Claude model may not suit another model, or even the same model later on. The Claude API lets an organization's token usage rise by a set margin above its recent peak each minute, and it keeps a minimum allowance for models with little recent use. The margin is the ramp limit's step and the minimum is its starting amount. Their values depend on the model and are subject to change, so a hard-coded figure can become wrong.